After a weekend move of his company's chat into Zoom Team Chat, a systems administrator named Kofi has internal tools that need to know which Zoom identifiers the moved rooms and people now have.

Two read operations in the Chat Migration tag of the Zoom Team Chat API return those identifiers:

```
GET /chat/migration/mappings/channels   getMigrationChannelsMapping
GET /chat/migration/mappings/users      getMigrationUsersMapping
```

The channels mapping gets migrated Zoom channel IDs, and the users mapping gets migrated Zoom user IDs. They are the only GET operations among the seven in that tag; the other five are POST calls that carry out the migration itself. Kofi calls them against `https://api.zoom.us/v2`. The listing comes from `team-chat.md`, the Team Chat endpoint inventory in the Zoom plugin for Claude, which says to confirm each operation's scopes on the Zoom API Hub page before implementation.